An engineer building an internal assistant gets two kinds of requests from colleagues. Some ask, "Which call covered the budget?" Others ask, "Show me my recordings from last week." He wants to know whether one sequence of calls handles both.

The zoom-mcp skill in the Zoom plugin (in Anthropic's knowledge-work-plugins repository) describes two separate paths through the Zoom MCP server, each built from two tool calls. Path 1 is semantic search and meeting assets. It calls `search_meetings` to find meetings by content, topic or time range, then `get_meeting_assets` to retrieve what is linked to the chosen meeting. Path 2 is recording-oriented retrieval. It calls `recordings_list` to list recordings by user and date, then `get_recording_resource` to fetch resources such as transcript timelines or playback URLs.

The budget question starts from a topic and takes Path 1. The recordings request starts from a user and dates and takes Path 2.